A marketing manager at a furniture retailer spends money on several ad platforms and wants help comparing results, checking whether spend is on pace, and working out why some ads convert poorly. A plugin in the Claude marketplace covers this ground: Ads Reporting & Optimization - Automations.app. It is made by Automations.app and listed under two categories, Marketing and Finances.

The plugin provides 18 read-only skills. Together they address cross-channel ads reporting, KPI normalization, pacing, creative and conversion diagnosis, attribution, and optimization recommendations. Her three questions map onto reporting, pacing and conversion diagnosis. Among the named skills are ads-attribution, ads-budget-allocation, ads-creative-review and ads-cross-channel-scorecard. To start, she opens the plugin's marketplace listing and chooses Add to Claude.